Effort is a Claude Platform setting that controls how many tokens Claude spends on a response, trading thoroughness for token efficiency. Per-message effort extends it to a conversation in progress: a per-message `output_config` changes the effort level for later turns. Changing effort this way keeps the prompt cache, which is the stored prompt prefix reused from a recent request.